While reviewing a draft summary meant for a prospective client, an advisor spots an account value that was calculated from other numbers rather than printed on any statement. He assumes that labelling such things only matters for the internal analyst document.

The prospect-intake skill of Anthropic's Claude for Financial Advisors plugin says otherwise. Its Inferred vs. Read flag, which separates figures read directly off a file from figures that were not, applies to every figure in all three outputs: the Prospect Summary, the Analyst Handoff and the What-to-Expect memo. Any number in the Prospect Summary or the memo that was computed, assumed, or taken from a prior conversation needs the same flag it would carry in the handoff. The calculated value he found should therefore be marked as inferred in the prospect-facing summary too.